The dataset lesson of the Claude Academy course "Claude with Google Cloud's Vertex AI" shows three test cases returned by its Python function `generate_dataset()`, which asks Claude for AWS-related tasks. One is to create a Python function that extracts the AWS region from an ARN. Another is to write a JSON configuration for an AWS Lambda function. The third is to develop a regular expression that validates an AWS S3 bucket name. They illustrate the realistic tasks that a run of the function should return.